Nadia writes the connection layer of a desktop MCP (Model Context Protocol) client that uses Streamable HTTP. A partner's server publishes twelve tools, and one asks for an argument to be copied into a header whose name is an empty string. Her code throws an error, and users lose all twelve tools.

SEP-2243 (created 2026-02-04, status Final) prescribes a narrower response. The annotation in question is `x-mcp-header`, which names the `Mcp-Param-{name}` header for a parameter. A client on Streamable HTTP MUST reject a tool definition in which any `x-mcp-header` value violates the constraints, and an empty value is one such violation. Rejection means excluding that tool from the result of `tools/list`, so a single malformed definition does not prevent valid tools from being used.

Nadia filters out the invalid tool and presents the other eleven. Clients on other transports such as stdio MAY ignore these annotations. The current MCP specification remains authoritative.